On Claude models with preserved thinking, an application that summarizes history with its own code finds that thinking in the turns it keeps fails the prefix check. The Claude API route that can keep this thinking valid, under specific conditions, is the beta feature compaction on demand. Applications can skip those conditions unless they return thinking blocks and also either retain recent turns or run compaction in the background.